The test prompt for the finished reminder project in Claude Academy's "Claude with Amazon Bedrock" course is "Set a reminder to go to the doctor. The appointment is in 100 days". With all three Python tools connected, it triggers three tool calls in sequence:

1. `get_current_datetime` gets today's date.
2. `add_duration_to_datetime` adds 100 days to that date.
3. `set_reminder` creates the reminder.

In the example run, the printed reminder was "Go to the doctor appointment" for 2025-07-12T00:00:00.